`uitoolkit.joinSession(sessionContainer, config)` starts a session in the web Zoom Video SDK UI Toolkit, Zoom's pre-built video chat interface. Its first argument is a DOM element such as a div. Its second is a config object holding `videoSDKJWT`, `sessionName`, `userName`, `sessionPasscode` and `featuresOptions`. The matching call `uitoolkit.closeSession(sessionContainer)` ends the session.

```javascript
const config = {
  videoSDKJWT: "your-jwt-token",
  sessionName: "SessionA",
  userName: "UserA",
  sessionPasscode: "abc123",
  featuresOptions: { video: true, audio: true, leave: true },
};

const sessionContainer = document.getElementById("sessionContainer");
uitoolkit.joinSession(sessionContainer, config);
```